Who determines the amount of thinking is what separates Claude's two thinking modes. When the model makes that choice and the developer guides it with the effort parameter, the mode is called adaptive thinking, as on Claude Opus 5.6 and Claude Sonnet 5.6. When the developer sets `budget_tokens` by hand on an earlier Claude model, the mode is called extended thinking.